**MCP: Add Server in Visual Studio Code**

**MCP: Add Server** is the Visual Studio Code command for connecting the editor to a Model Context Protocol (MCP) server, and it can be used to test a server protected with OAuth. Run it from the Command Palette, choose HTTP, and enter the server's URL, for example `http://localhost:3000/mcp`. Connecting from a client like this is an alternative to running the authorization flow with the MCP Inspector.